# Code review: porting a telemetry destination update to Claude Platform on AWS

A pull request moves a shell script from the direct Claude API to Claude Platform on AWS. The script updates a telemetry destination, the OTLP/HTTP endpoint that receives an organization's OpenTelemetry spans. The submitted version:

```bash
curl https://api.anthropic.com/v1/organizations/telemetry_destinations/$DESTINATION_ID \
    -H 'Content-Type: application/json' \
    -H 'anthropic-version: 2026-10-21' \
    -H "Authorization: Bearer $ANTHROPIC_API_KEY" \
    -H "anthropic-workspace-id: $ANTHROPIC_AWS_WORKSPACE_ID" \
    -d '{}'
```

**Host.** This still targets `api.anthropic.com`. Claude Platform on AWS uses `aws-external-anthropic.$AWS_REGION.api.aws`, with the region inside the hostname. The path stays as it is.

**Authentication.** Please drop the bearer API key. The AWS form of this call is signed with AWS SigV4, using `--aws-sigv4` with the service name `aws-external-anthropic` and the AWS key pair in `--user`.

**Session token.** `AWS_SESSION_TOKEN` is missing. It goes in the `x-amz-security-token` header.

**Workspace header.** Adding `anthropic-workspace-id` matches the AWS form of the request. The direct Claude API and Google Cloud (Anthropic managed) forms don't include it.

**Body.** An update has to send at least one field, so `{}` can't ship. The ticket asks to clear the display name, and `display_name` accepts `null` for that.

Suggested revision:

```bash
curl https://aws-external-anthropic.$AWS_REGION.api.aws/v1/organizations/telemetry_destinations/$DESTINATION_ID \
    -H 'Content-Type: application/json' \
    -H 'anthropic-version: 2026-10-21' \
    --aws-sigv4 "aws:amz:$AWS_REGION:aws-external-anthropic" \
    --user "$AWS_ACCESS_KEY_ID:$AWS_SECRET_ACCESS_KEY" \
    -H "x-amz-security-token: $AWS_SESSION_TOKEN" \
    -H "anthropic-workspace-id: $ANTHROPIC_AWS_WORKSPACE_ID" \
    -d '{"display_name": null}'
```